**How to switch on Claude's Research, web search and Google features (as of April 15, 2025)**

These steps reflect availability on the day Anthropic announced Research and the Google Workspace integration for the Claude apps.

**1. Check eligibility for Research.** Research, the mode in which Claude searches the web and connected work context to answer a question, launched in early beta. It required a Max, Team or Enterprise plan and was offered in the United States, Japan and Brazil. An editor's note on the announcement says its mentions of Max from before October 30, 2026 include what are now the Max and Ultra plans. Eligible users turned the feature on by toggling the Research setting in chat.

**2. Confirm web search.** Web search had launched in the United States in March 2025 and was now also available in Brazil and Japan. Paid plans in these regions had it enabled automatically. A Claude for Work organization was the exception, because its administrator had to enable web search in settings.

**3. Connect Google Workspace.** The integration was in beta for all paid users and was found in profile settings. On Team and Enterprise plans the order mattered: an admin first had to enable Google Workspace access domain-wide, and only then could individual users connect their accounts.

**4. Enable Google Docs cataloging (Enterprise plan admins).** A Claude Enterprise administrator could turn on cataloging for the entire organization to improve retrieval quality and accuracy. With it enabled, Claude uses a specialized index of the organization's documents to locate information, including material buried in long documents or spread over multiple files.